**Q: What do I pick for the connection type when adding our own MCP server in Claude Desktop on 3P? The labels in the window don't match what I see in other people's config.**

The setting is the required `transport` field of a `managedMcpServers` entry, and it determines how the app connects. The value `http` appears in the in-app configuration window as **Streamable HTTP**, and `sse` appears as **SSE (legacy)**. Both are for remote servers. A server that runs as a local command uses stdio.

There is also a policy-only option, which connects to nothing and serves only to set the tool policy of a plugin server. Bundled connectors such as GitHub work differently: their entries set `server` instead of a transport.

```json
{
  "name": "internal-tools",
  "transport": "http",
  "url": "https://mcp.example.com/mcp"
}
```